**Up on an empty prompt after Ctrl+C**

The Up key, pressed on an empty Claude Code prompt, gained a recovery function in version 2.1.288, released October 2, 2026. After a prompt had been cleared with Ctrl+C, pressing Up brought the draft back. The restored draft included pasted text and pasted images along with the words that had been typed.